**Alerting specification: two routes for Claude Messages API 429 responses**

**Goal.** A service that calls the Claude Messages API should page a human only when waiting briefly will not fix the problem.

**Signal.** Status 429 and error type `rate_limit_error` appear in both cases below, so neither is usable as the routing key. The monitor reads `error.details.error_code` instead.

**Route A: monthly spend cap.**
- *Condition:* `error.details.error_code` equals `enforced_spend_limit_reached`, meaning the organization has spent the monthly maximum of its usage tier.
- *Action:* page the account owner and stop sending work.
- *Reason:* this response has no `retry-after` header, and every retry fails until access resumes, including those the SDK makes automatically.
- *Link in the alert:* the Claude Console's Spend limits page, `platform.claude.com/spending/spend-limits`, which shows the monthly cap and holds any spend limit the organization set for itself.

**Route B: ordinary rate limit.**
- *Condition:* a 429 without that error code.
- *Action:* record a metric, slow the sender and try again. When the response has a `retry-after` header, wait that many seconds.
- *Reason:* the API uses a token bucket, so capacity is replenished continuously up to the organization's maximum and does not wait for a fixed reset.
- *Link in the alert:* the Rate limits page, `platform.claude.com/spending/rate-limits`, which lists the organization's tier and current limits.

**Escalation from Route B.** If rate limit errors persist under normal, evenly paced traffic, the workload may have outgrown the standard limits of its tier. Tiers are assigned automatically from usage history and account standing, and an organization that needs more can request higher limits.